Claude may read a folder that the user never attached during a task in the Claude tab of Claude Desktop on third-party (3P), provided the administrator listed that folder. Auto mode extends this to changing files there, except where the folder's entry has `mode` set to `ro`. Local MCP servers are a separate matter: they run as the user, and the list places no limit on them. The list in question is `allowedWorkspaceFolders`, whose role is to control what users can attach as workspace folders.